Customers of a regional bank would rather pick a time to be phoned back than wait on hold. Ravi, a web developer there, is sketching a booking page that shows availability, books the call and lets a customer withdraw.

The Zoom Contact Center API supports scheduled callbacks on a queue, with three operations under `/contact_center/queues/{queueId}/scheduled_callbacks/`:

```
GET    /contact_center/queues/{queueId}/scheduled_callbacks/supportive_slots
POST   /contact_center/queues/{queueId}/scheduled_callbacks/events
DELETE /contact_center/queues/{queueId}/scheduled_callbacks/attendees/{attendeeId}
```

GET on `supportive_slots` lists the queue's scheduled-callback availability, which feeds Ravi's page. POST on `events` schedules a callback on the queue. DELETE on `attendees/{attendeeId}` removes an attendee from a scheduled callback event, which covers the withdrawal. The Zoom plugin in anthropics/knowledge-work-plugins records these endpoints in its Contact Center reference and advises checking the Zoom API Hub operation page for the exact scopes.